Idle compaction is a Claude Code terminal feature added in version 2.1.299 (October 14, 2026). When a conversation of 200K+ tokens sat idle for about 54 minutes, Claude Code compacted it before its one-hour prompt cache expired, so the next message did not have to reprocess the whole conversation. The environment variable `CLAUDE_CODE_IDLE_COMPACT_MIN_TOKENS` changes the 200K-token minimum. To turn idle compaction off, put this in settings.json:

```json
{
  "idleCompaction": false
}
```

Both the variable and the setting need Claude Code v2.1.290 or later.